`GLEAN_BASE_URL` is the variable that the enterprise-search skill, in Anthropic's claude-tag-plugins repository, uses as the base of its Glean requests, which go to `${GLEAN_BASE_URL}/rest/api/v1/...`. It should point at the API/backend host. The skill's API reference says that an HTML body rather than JSON, on any status, almost always means the variable points at the web UI host instead.